A redline suggestion, meaning specific alternative contract language, is included only for clauses rated YELLOW or RED in reviews from Anthropic's Legal Productivity Plugin. The template marks the condition this way:

```
**Redline suggestion**: [specific language, if YELLOW or RED]
```

Every major clause category gets a GREEN, YELLOW or RED label along with a summary of the provision, the organization's standard playbook position, a description of the gap, and what that gap means practically for the business. This repeated entry makes up the Clause-by-Clause Analysis in the `/review-contract` skill's output.